The sponsor, as described in the Section 10.5 guidance of Anthropic's clinical-trial-protocol skill, holds overall oversight of a study. Its duties include regulatory submissions: the Investigational New Drug (IND) or Investigational Device Exemption (IDE) filing, safety and annual reports, and amendments. The sponsor also handles funding, monitoring and quality assurance (QA), data management covering the electronic case report form (eCRF) and database, safety reporting, study supplies and site support. At closeout it is responsible for the final report, results posting and archiving.